# How to send a first message to Claude through Microsoft Foundry in TypeScript

These steps call Claude via Microsoft Azure AI Foundry with the Anthropic SDK for Microsoft Foundry, authenticating with an API key.

**1. Install the package.**

```bash
npm install @anthropic-ai/foundry-sdk
```

**2. Store the key.** Put your API key in the environment variable `ANTHROPIC_FOUNDRY_API_KEY`. The client's `apiKey` option defaults to this variable.

**3. Import the client class and construct it.** The class is called `AnthropicFoundry`. Replace `'example-resource'` with the name of your own Foundry resource.

```ts
import { AnthropicFoundry } from '@anthropic-ai/foundry-sdk';

const client = new AnthropicFoundry({
  apiKey: process.env.ANTHROPIC_FOUNDRY_API_KEY,
  resource: 'example-resource',
});
```

Because `apiKey` already defaults to `process.env.ANTHROPIC_FOUNDRY_API_KEY`, the line that passes it repeats the default. Writing it out shows readers of the code where the key comes from.

**4. Send the message.** Call `client.messages.create` with a model, a `max_tokens` value and an array of messages, and await the result.

```ts
const message = await client.messages.create({
  model: 'claude-sonnet-5-6',
  max_tokens: 1024,
  messages: [{ role: 'user', content: 'Hello, Claude!' }],
});
```

**5. Read the reply.** The answer from `claude-sonnet-5-6` is in the `content` property of the returned message.

```ts
console.log(message.content);
```

Steps 4 and 5 stay the same if the client is later switched from an API key to Azure AD (Microsoft Entra) authentication.